The `RULES.md` of tinyshop, a sample shop service in Anthropic's claude-cookbooks repository, fixes how times and lists behave under its "Reports and files" heading. Times are timezone-aware and in UTC everywhere, and a time without an offset is bad input. Paging through a list shows every order exactly once. These are rules 25 and 27 of the 35.